Where does the beta flag go in a bulk job? A developer building a chess-lesson generator in Ruby wanted a Claude feature that is still in beta for her overnight submission of annotated games, and her first instinct was to tuck the flag inside each request.

For a Message Batch (many Claude API requests submitted together) that uses beta features, the Claude Ruby SDK needs two changes. The call goes through `client.beta.messages.batches` instead of `client.messages.batches`, and `betas:` is passed beside `requests:`, at the top level of the call.

```ruby
batch = client.beta.messages.batches.create(
  betas: betas, # the beta features this batch uses
  requests: [{
    custom_id: "game-1",
    params: {
      model: :"claude-opus-5-6",
      max_tokens: 16000,
      messages: [{ role: "user", content: "Explain the opening ideas in this game" }]
    }
  }]
)
```

Each request keeps its usual `custom_id` and `params`.